**Q: If I skip `toolPolicy` on a built-in connector, will Claude send or change things without checking with the user?**

In most cases it checks first. Each built-in server entry in Claude Desktop on third-party (3P) deployments accepts the same per-tool `toolPolicy` as any managed server. With no policy, Claude asks the user before each call to a built-in write tool, with two exceptions:

- A task running in Auto mode, where a safety classifier decides in place of the user (Claude Desktop 19.39161.1 or later).
- Most Microsoft 365 write tools in Claude Desktop 20.12914.0 or later, in a Code session in Auto mode or bypass permissions mode.

Setting a tool to `"ask"` in `toolPolicy` makes Claude ask before every call to it.